The same unlisted host produces two different symptoms for an agent in Claude Managed Agents (beta) when its cloud environment has `limited` networking. Pages from that host are left out of what `web_search` returns, and a direct `web_fetch` of one of its URLs hands the agent an error result. Running on Anthropic's servers does not exempt either tool. Both outcomes trace back to the host not matching `allowed_hosts`.